Hannah, a platform engineer at an insurance company, is filling in the header fields of her HTTP client to test a zipped plugin collection against claude.ai. She is unsure where the key goes and which version string to send.

For the Claude API endpoint Validate Plugin Marketplace Archive (`POST /v1/organizations/plugin_marketplaces/validate_archive`), the example request passes the key as a bearer token and sends a version header:

```bash
-H 'anthropic-version: 2026-10-21' \
-H "Authorization: Bearer $ANTHROPIC_API_KEY"
```

The key must be an Admin API key with the `read:plugins` or `write:plugins` scope; `read:org_audit` and `read:compliance_org_data` do not grant access. The `anthropic-beta: ce-plugins-2026-09-01` header is accepted but not required, and a request without it must send `anthropic-version`. Hannah's company is a Claude Enterprise organization, the only kind the Plugins API serves. Claude Platform (Claude Console) organizations and those with HIPAA readiness enabled are excluded.